Nadia works in accounts payable and has no use for the press-release workflow that her company handed to all staff in Claude. She has looked for a way to delete it and found none.

That workflow is a provisioned skill: a packaged workflow that an owner distributed across a Claude Team or Enterprise organization. Individual users cannot delete provisioned skills, because only owners can add or remove organization-wide skills. Nadia can toggle the skill off for her own use in **Customize > Skills**. Owner-provisioned skills are enabled by default for everyone, which is why it was on for her in the first place. If she thinks the skill should disappear for the whole company, she needs to ask an owner, who can select "Remove from library" on the "Inventory" tab of **Organization settings > Plugins & skills**.